Twelve out of 17 is the share of tools whose names start with `load_` in one Claude marketplace listing. Three of the twelve continue with "spend": `load_spend_export`, `load_spend_exports` and `load_spend_programs`. The other nine are `load_cards`, `load_departments`, `load_entities`, `load_limits`, `load_locations`, `load_memos`, `load_purchase_orders`, `load_users` and `load_vendors`. All twelve belong to the tool list for Ramp.